**Q: Which parts of the clinic profile can `/legal-clinic:customize` change? List them.**

The customize skill in the legal-clinic plugin (anthropics/claude-for-legal) groups the clinic profile into ten sections:

1. Clinic profile
2. Jurisdiction
3. Supervision style
4. Practice-area templates
5. Semester
6. Output safeguards
7. Seed documents
8. Outputs
9. Workflow
10. Integrations

After reading the config, Claude is told to show these groups as a map, each with a one-line summary of its current value. It then asks: "What would you like to adjust? Pick a section, or describe the change in your own words."